A product manager designing remote music lessons asks three questions: when does a lesson officially start, who is in charge, and do students need to type a code to get in? For the Zoom Video SDK for Web, the video-sdk skill of the partner-built Zoom plugin answers all three in its notes on `client.join(topic, signature, userName, password)`.

A session begins when the first user joins. The host is the user whose JWT, the server-issued Video SDK token passed as `signature`, carries `role=1`, so the teacher's token should have that role. The `password` argument is optional in general, but once the host has set a password, every user must supply it. For the lesson flow, that means that if the teacher protects the session, the student page has to collect the password and pass it when joining.